Uncommitted edits in a Claude Code background session's worktree can be lost on deletion, and whether they survive depends on how you delete. The worktree in question is the separate git checkout Claude created so the session could write files in isolation. Deleting from agent view (research preview, opened with `claude agents`) by pressing `Ctrl+X` twice discards that worktree together with its uncommitted changes, which is why you commit first. The method that keeps a worktree with uncommitted changes, and keeps the session row with it, is `claude rm`.